A freelance developer has been hired to write a program that collects items from a furniture retailer's catalog, which runs across many pages. Her earlier attempts at such programs were quick hacks, and this client expects something fit for real use. She would like to be led through the job in order.

The scraper builder skill in the Bright Data plugin for Claude Code is made for this. It walks the user through a 6-phase workflow for creating production-ready scrapers. The workflow runs from requirements gathering and site reconnaissance, where the needs and the target site are examined, to selector extraction, pagination handling and final assembly. Selectors identify the parts of a page to collect, and pagination handling deals with results spread over several pages. She launches the builder with the prompt "Build me a scraper for product listings on this site".